**Q: A labmate told me that Biomni, the Claude-based research agent, did in about half an hour an analysis that took people weeks. That sounded exaggerated to me. Is there a real number behind it?**

Your labmate has it about right. Anthropic's case study on Biomni, the biomedical AI agent that Stanford researchers built on Claude, reports that it completed a wearable bioinformatics analysis in 35 minutes, versus 3 weeks for human experts. The case study describes that result as 800x faster. The 800x figure belongs to this particular comparison on the wearable analysis. Elsewhere, the same case study uses a 100x figure when it describes Biomni's speedup in bioinformatics analysis more generally.